**Default addresses in `PROXY_IMAGE` and `TUNNEL_CLIENT_IMAGE`**

`PROXY_IMAGE` and `TUNNEL_CLIENT_IMAGE` start out pointing at `us-docker.pkg.dev/anthropic-public-registry` in the `.env` file of a Claude Enterprise MCP tunnel on Docker Compose. The first names the `tunnel-gateway` image, which is the proxy, and the second names `tunnel-client`. Both end in a digest placeholder that you fill in. If you copied the release to a private registry, replace both values with the addresses of your copies.

```bash
PROXY_IMAGE=us-docker.pkg.dev/anthropic-public-registry/images/tunnel-gateway@<gateway-digest>
TUNNEL_CLIENT_IMAGE=us-docker.pkg.dev/anthropic-public-registry/images/tunnel-client@<client-digest>
```